**Why not just ask the agent to paste its files into chat?**

*The session-filtered file list is returning an error for my Claude Managed Agents session. Having the agent print the contents seems simpler anyway. Could that be my permanent approach?*

It works as a stopgap. When `scope_id` filtering is unavailable, because the endpoint errors or your SDK is too old, send a follow-up `user.message` asking the agent to `read` each file under `/mnt/session/outputs/` and return the contents. The file bodies stream back as `agent.message` text.

Two limits rule it out as the main route: it handles text files only, and it costs output tokens. Use it to get unblocked, then return to `files.list` with `scope_id` and the `managed-agents-2026-04-01` beta header, followed by `files.download`.